Scrolling the alerts over coffee, Samuel, a QA lead at a streaming service, sees a small flag under last night's alarm and wonders whether the outage is over.

The flag means something narrower. On every alert investigation, asked for or not, the claude-tag-oncall plugin for @Claude Tag has Claude keep exactly one reaction on the Slack alert. It is 👀 from the moment Claude starts looking. When the work is done, 👀 is removed and swapped for 🏁 `checkered_flag`, or for 🔁 `repeat` on a flapping close, or for the verdict a person still has to act on. The swap covers every relay of the alert deduped into the same thread, not just the first. The plugin uses a flag rather than a checkmark so that it reads as the investigation finishing, not the incident being resolved.